`templates/viewer.html` is the starting file for artwork made with the algorithmic-art skill in anthropics/skills, and the skill labels four of its parts FIXED, meaning Claude should always include them exactly as shown. They are the layout structure (header, sidebar, main canvas area), the Anthropic branding (UI colors, fonts, gradients), the sidebar's Seed section and the sidebar's Actions section. The Seed section contains a seed display, Previous/Next buttons, a Random button, and a jump-to-seed input with a Go button.